The `anthropic-version` header is required on every request to Anthropic's Compliance API, the endpoints under `/v1/compliance/*`. Its value has to be one of the available API versions, such as `2026-10-21`. This cURL call, for an organization that uses a Compliance Access Key, sets the header while fetching the most recent activity event:

```bash
curl --fail-with-body -sS \
  "https://api.anthropic.com/v1/compliance/activities?limit=1" \
  -H "x-api-key: $ANTHROPIC_COMPLIANCE_ACCESS_KEY" \
  -H "anthropic-version: 2026-10-21"
```